An administrator at a publishing house shelved an old agent project's saved memory last quarter. Today an editor asks about it, and when he pulls the list from Amazon Bedrock, the entry is nowhere to be seen.

The missing entry matches the default behavior of List Memory Stores (Amazon Bedrock), the beta Claude API endpoint at `GET /anthropic/v1/memory_stores`. It lists memory stores, which are named Managed Agents resources that attach to sessions, and it leaves archived stores out unless asked. The optional boolean query parameter `include_archived` defaults to false. Setting it to true adds archived stores to the results:

```http
GET /anthropic/v1/memory_stores?include_archived=true
```

In the response, he can spot the shelved store by its `archived_at` field, which holds the time of archiving and is null for stores that haven't been archived. The parameter must be repeated on each further page request.